**Q: How do I set up the Ruby LSP plugin for Claude Code? Is there a minimum Ruby version?**

There is: Ruby 3.0+ must be available in your environment. Setup has three parts. Install the Ruby LSP plugin, make sure that Ruby 3.0+ is present, and install the language server, which is distributed as the `ruby-lsp` gem.

The gem can be installed directly:

```
gem install ruby-lsp
```

Alternatively, add this line to your Gemfile:

```ruby
gem 'ruby-lsp'
```

Either route is fine. Once the plugin is enabled, Claude Code automatically gains Ruby code intelligence through the Ruby Language Server, and you can make requests like "go to the definition of this method."